`AzureExternalKeyConfigParam` is the Azure Key Vault form of `provider_config` in the Claude API endpoint `POST /v1/organizations/external_keys`. It requires `type: "azure"`, `key_name` (the name of the key within the vault), `tenant_id` (the Azure AD tenant ID) and `vault_uri`. The last is the Key Vault data-plane URI, written as `https://{vault-name}.vault.azure.net` or `https://{hsm-name}.managedhsm.azure.net`.

```json
"provider_config": {
  "type": "azure",
  "key_name": "<key name within the vault>",
  "tenant_id": "<Azure AD tenant ID>",
  "vault_uri": "https://{vault-name}.vault.azure.net"
}
```